**Q: For Claude's output speed I divide total tokens by the whole request duration. My numbers look low. What's off?**

Your denominator is too long. Output speed, written OTPS and counted in tokens per second, describes how fast a Claude API response arrives between the first token and the last. The wait before the first token falls outside that span. Make sure the token count includes thinking too, since thinking is part of output speed.

The duration you have been using is a different measure: time to finish, which some people call TTLT. It is the wait until the response is complete. Keep it as its own metric next to OTPS.